A developer running a real-estate listing writer on the Claude API sees that his card was charged for a top-up, even though his Claude Console organization still shows $150 of credit from his Claude Ultra plan. He suspects a billing bug.

Two rules explain how the balances interact. First, API credits included with a Max, Ultra, or Team plan are spent before any credits the organization has purchased. Second, auto-reload, the setting that adds credits to the purchased balance, looks at that purchased balance alone. When it reaches the threshold, the reload happens, whether or not included credits are left.

So his remaining $150 doesn't count toward the threshold, and a top-up in this state is expected behavior. His listing requests will draw down the included $150 first and start on purchased credits afterward.